**I'm new to tool use. Claude calls my test runner, which takes minutes, and everything blocks. How do I let Claude carry on meanwhile (Python)?**

Use async tools on the Claude Messages API. Start the job in the background and immediately answer the call with a `tool_result` marked `"status": "running"`. Here `run_tests` is your slow function, and `tool_use_id` and `package` come from Claude's call:

```python
from concurrent import futures

executor = futures.ThreadPoolExecutor()
running = {}

running[tool_use_id] = executor.submit(run_tests, package)
result = {
    "type": "tool_result",
    "tool_use_id": tool_use_id,
    "content": f"Started the tests of {package}. They are still running.",
    "status": "running",
}
```

The tool's definition stays the same, but `tools` must also declare the wait tool (`wait_20261101`). You send the real outcome later. Quick tools need none of this: run them directly and return a final result.